# How to Start Zoom RTMS and Pick Up the Connection Details

These steps follow the RTMS bot example in the `rtms` skill of the partner-built Zoom plugin for Claude. RTMS (Real-Time Media Streams) lets an invisible, read-only bot receive a meeting's media over WebSockets.

**1. Start RTMS in one of two ways.** The REST API trigger is optional. It is a POST with a Bearer access token and a JSON body:

```bash
curl -X POST "https://api.zoom.us/v2/meetings/{meetingId}/rtms" \
  -H "Authorization: Bearer YOUR_ACCESS_TOKEN" \
  -H "Content-Type: application/json" \
  -d '{
    "type": "meeting"
  }'
```

The response carries an `rtms_id` and a `status` of `"starting"`. Alternatively, the host starts it from inside the meeting by clicking **Apps**, then the RTMS app, then **Start RTMS**.

**2. Wait for the webhook.** Either route fires the same event, `meeting.rtms_started`. The example marks this step as required: RTMS depends on the webhook and has no polling alternative. If the event never arrives, RTMS is unavailable and the bot should abort.

**3. Read the payload.** Four fields come from `event.payload.object`:

```javascript
const rtmsInfo = {
    meetingUuid: event.payload.object.uuid,
    signalingUrl: event.payload.object.signaling_url,
    mediaUrl: event.payload.object.media_url,
    sessionKey: event.payload.object.session_key
};
```

**4. Hand the details on.** The example keeps a Map named `pendingConnections` that holds waiters, meaning code already waiting for a given meeting's webhook, keyed by meeting UUID. When a waiter exists for the UUID, the handler resolves it with `rtmsInfo` and deletes the entry. Without a waiter, the handler calls `connectToRTMS(rtmsInfo)` directly.